**Do we have to bring our own encryption key for EFS, and what does it buy us?**

*I'm new to this. We're becoming an Enterprise Frontier Safeguards platform on Google Cloud, and I can't tell whether creating a key is mandatory.*

It's optional. With Enterprise Frontier Safeguards (EFS, in beta) on Claude models on Google Cloud, your bucket stores records, which are encrypted copies of prompts and responses. Supplying your own key gives you a way to shut off access to those records: you disable the key.

That control has a cost. Disabling the key also stops your end customers' requests, so you can't lock the records this way while their Claude traffic keeps flowing. If you go without a key, omit the customer-managed encryption key (`cmek`) settings when saving your buckets with Anthropic.